Can an encryption key be detached from a workspace later, and can the bucket be reused by a second organization? For a Claude Platform workspace with Enterprise Frontier Safeguards (EFS), the answer to both is no. Once a customer-managed key is attached, the attachment can't be reversed. The attached bucket becomes unavailable as customer-owned storage to every other Anthropic organization. Both effects apply when a company sets up the EFS workspace that carries its customers' traffic.